**Q: I'm new to this. What does a "federation rule" in the Claude API actually do when my workload shows up with its identity token?**

A federation rule (object type `federation_rule`) is an authorization rule that binds an external OIDC identity to Anthropic. During token exchange, the rule evaluates its match conditions against the verified JWT that your workload presents. If they pass, it mints an OAuth access token for the resolved target, which is the identity that the token acts as.

Each minted token is scoped to a single workspace where the rule is enabled. A rule can be enabled for several workspaces, but one token still covers only one of them, and the caller chooses which one at exchange time.